**Porting a Security posture fetch to our in-house HTTP client. Which headers and query parameters should I reproduce?**

A complete Compliance API request has two headers and four URL-encoded parameters:

```bash
curl --fail-with-body -sS -G \
  "https://api.anthropic.com/v1/compliance/activities" \
  -H "x-api-key: $ANTHROPIC_COMPLIANCE_ACCESS_KEY" \
  -H "anthropic-version: 2026-10-21" \
  --data-urlencode "activity_types[]=org_security_control_attestation_updated" \
  --data-urlencode "created_at.gte=2026-10-20T00:00:00Z" \
  --data-urlencode "order=asc" \
  --data-urlencode "limit=5000"
```

The `x-api-key` header carries your Compliance Access Key, and `anthropic-version` is `2026-10-21`. Among the parameters, `activity_types[]` narrows the Activity Feed to Security posture activities, `created_at.gte` is the earliest `created_at` to read, `order=asc` puts the oldest activities first, and `limit` is set to `5000`. Have your client URL-encode each parameter, as `--data-urlencode` does in cURL.